**Q: I've used a few of these advisor workflows. With the estate and tax brief, what shows up in chat versus the file, and what am I meant to do with a mismatch it flags?**

The estate-and-tax-brief skill in Anthropic's Claude for Financial Advisors plugin tells Claude to lead its chat response with the brief's Executive Summary, the same two or three plain-English sentences on the household's estate-funding picture that open the file. The comparison table, which sets intended against actual titling and beneficiaries, stays in the file, and so do the prioritized flags. For any flagged mismatch, Claude recommends that you involve the household's estate attorney before advising the client on next steps, and that sentence appears on each flag.